Why would a newer Claude web search version miss out on HIPAA readiness, Legacy ZDR and EFS ZDR by default when web search itself is eligible for Zero Data Retention (with restrictions for Covered Models)? The cause is dynamic filtering, the code-based result filtering that `web_search_20260209` and subsequent versions use. Turning that feature off is done on the tool entry, as below, and the setting responsible is `"allowed_callers": ["direct"]`.

```json
{
  "type": "web_search_20260318",
  "name": "web_search",
  "allowed_callers": ["direct"]
}
```